**Decision guide: environment variables affected by Claude Code 2.1.273**

Claude Code 2.1.273, released September 15, 2026, touched four environment variables that matter to teams running Claude Code on company infrastructure. Each one answers a different need.

**Traffic passes through an LLM gateway, and the gateway should receive extra request headers.** The release added five headers for LLM gateways: `x-claude-code-request-class`, `x-claude-code-agent-type`, `x-claude-code-prev-tool-durations`, `x-claude-code-compaction` and `x-claude-code-context-compacted`. They were opt-in, enabled with `CLAUDE_CODE_GATEWAY_HINT_HEADERS=1`.

**Auto mode runs on Bedrock, Vertex or Foundry.** On those three platforms, 2.1.273 made the local classifier the default for auto mode, a choice described as holding "for now". A team that preferred the platform's server-side classifier set `CLAUDE_CODE_AUTO_MODE_SERVER=1`. A team content with the local classifier left the variable unset.

**Cost and token metrics should show what produced the usage.** The OpenTelemetry setting `OTEL_LOG_TOOL_DETAILS=1` was extended so that it also put the real names of agents, skills, plugins and MCP servers on cost and token metrics.

**The network uses a corporate certificate authority (CA) that isn't trusted.** SSL certificate and proxy connection errors shown during a session were improved to name the error code and what to fix. For an untrusted corporate CA, the fix named was `NODE_EXTRA_CA_CERTS`.

The first three variables are switches set to `1`. A team that wanted all three behaviors on 2.1.273 could start Claude Code like this:

```bash
export CLAUDE_CODE_GATEWAY_HINT_HEADERS=1   # LLM gateway headers
export CLAUDE_CODE_AUTO_MODE_SERVER=1       # Bedrock, Vertex, Foundry
export OTEL_LOG_TOOL_DETAILS=1              # real names on cost and token metrics
claude
```

Running `claude --version` shows which version is installed.